**Where the scVI-Tools skill bundle is particularly useful**

The scVI-Tools skill bundle for Claude, a single skill for deep learning-based single-cell analysis, is particularly useful in four kinds of research: multi-batch experiments, multimodal assays (CITE-seq and multiome), spatial transcriptomics, and scATAC-seq. Researchers in these areas are the ones it most helps when they need guidance on model selection, parameter tuning and best practices.